Showing the agent's words in a terminal while tailing a Claude Managed Agents session takes a short inner loop in Go. Convert the streamed event with `AsAny()`, switch on its concrete type, and in the matching case range over `Content` and print the `Text` of every block. Here `stream` was opened with `client.Beta.Sessions.Events.StreamEvents`.

```go
for stream.Next() {
    event := stream.Current()
    switch event := event.AsAny().(type) {
    case anthropic.BetaManagedAgentsAgentMessageEvent:
        for _, block := range event.Content {
            fmt.Print(block.Text)
        }
    }
}
```

The case to handle is `BetaManagedAgentsAgentMessageEvent`.